`ElasticsearchBM25.search(query, k=20)` runs the keyword half of hybrid retrieval in the Claude Cookbook guide "Enhancing RAG with contextual retrieval" (September 13, 2024). The Python method first refreshes the index, then sends an Elasticsearch `multi_match` query over two fields: the raw chunk and its generated context. For each hit it returns a dict with `doc_id`, `original_index`, `content`, `contextualized_content` and `score`.

```python
self.es_client.indices.refresh(index=self.index_name)
response = self.es_client.search(
    index=self.index_name,
    query={
        "multi_match": {
            "query": query,
            "fields": ["content", "contextualized_content"],
        }
    },
    size=k,
)
```